**Status `active` doesn't mean data is flowing yet**

A bucket that reads `active` has been attached to a workspace, but the attach takes effect later. Check that objects reach the Google Cloud Storage bucket before you send traffic that needs to land in it. The status comes from a Claude Admin API workspace update on an activated bucket, shown with the Python SDK:

```python
client = anthropic.Anthropic()

workspace = client.beta.organization.workspaces.update(
    "wrkspc_01AbCdEfGhJkLmNpQrStUvWx",
    inference_data_privacy={
        "safeguards_storage": {
            "type": "external",
            "external_storage_id": "estrg_01SDCCSbTxrXDpWc1phhtcfK",
        },
        "human_review": {"type": "disabled"},
    },
    betas=["efs-2026-10-01"],
)

privacy = workspace.inference_data_privacy
if privacy and privacy.safeguards_storage:
    print(f"safeguards_storage: {privacy.safeguards_storage.type}")
```

The call sends `POST /v1/organizations/workspaces/{workspace_id}`, and its `safeguards_storage` field matches **Sealed Safety Data storage** in the Console for Enterprise Frontier Safeguards (beta).